A game programmer has already told Claude Code to keep its file edits inside her project. Her build relies on scripts run from the command line, though, and she asks whether those are fenced in as well.

They aren't. The setting she turned on, `permissions.blockWritesOutsideWorkingDirectories`, makes only the Write, Edit, and NotebookEdit tools refuse paths outside the working directories. Shell commands fall outside its coverage, as do MCP tools and hooks. For the shell, Anthropic's Claude Code changelog names a different control: "Use sandboxing to limit where shell commands write."

Her setup therefore has two parts. The permissions setting, which needs Claude Code 2.1.314 or later, keeps the three file tools inside the project. Sandboxing is what she adds to restrict where shell commands, such as her build scripts, can write.